**Q: I'd love to play with Eksplane and maybe demo it to my team, but I don't have an AWS account. Is that possible?**

It is, through the try-it skill in the Eksplane plugin for Claude. That skill runs Eksplane without an AWS account by putting the whole platform and a sample shop on one Linux machine or a GitHub Codespace, and you can then practise on it. The Claude marketplace listing says the skill is for someone who wants to try, demo, evaluate or sandbox Eksplane, so a team demo fits. The plugin's read-only Eksplane MCP server also provides trial guidance.